A need for automated metadata extraction signals that Claude is worth using on legal documents. Metadata here means details such as the parties involved, dates, contract terms, and specific clauses. Claude can both extract these details and categorize them, which helps organize large document sets for search, analysis, and management. Contract management, compliance checks, and searchable databases of legal information are the uses where this helps especially.